Picture a Claude Managed Agents agent that compiles a report every night. Nothing in the application starts each run or loops over a session, because there is no per-run kickoff to send. The schedule is declared during setup, in a resource called a deployment (beta). With the `ant` CLI, its file joins the agent and environment in one command:

```sh
ant apply agents/<name>.md environments/<name>.yaml deployments/<name>.md
```

With an SDK version that exposes deployments, the developer waits until the agent and environment IDs exist, then passes `schedule`, `initial_events` and `async_tools` to `deployments.create()`.